**File path restrictions for plugin uploads**

*I always put scripts in `bin/` at the project root. Any reason that wouldn't work for a Claude plugin upload? Other path gotchas?*

That habit will get the upload refused. The Plugins API for Claude Enterprise organizations allows no file under a top-level `bin/` directory, so move your executables to another directory.

Paths must also be relative and free of `..`. The permitted characters are letters, digits, spaces and `_ . - / ( ) ,`.

Near-duplicate paths are the other trap. Two files can't have paths whose only difference is letter case, Unicode normalization, or trailing dots and spaces. Uploading both `Read.md` and `read.md` breaks this rule. These requirements cover creating a plugin as well as creating a version, and a violation returns `400`.